**Letting one shared environment reach a domain**

Suppose Claude Code cloud sessions in a single shared environment need a new host, and the organization has the unified HIPAA configuration applied. The Owner doesn't change **Allow network egress** at **Organization settings > Capabilities**, whatever its current state. The work happens in the environment itself, whose **Network access** level must be set to **Limited**. To reach that selector, the Owner goes to claude.ai/admin-settings and opens the environment for editing from the **Cloud environments** page.